`source_type` is a read-only String in the `anthropic_rbac_groups` data source of the Anthropic Terraform provider, and it records how an RBAC (role-based access control) Group was created. It has two available values. `"direct"` marks a group created directly, for example in the organization's admin settings. `"scim"` marks a group provisioned by the identity provider.